**Why a directory-setup hook may stay silent in Claude Code**

If you gave Claude Code another directory and your setup hook never ran, check how the directory arrived. Launching with `--add-dir` is a startup action, and directories supplied that way are handled by `SessionStart` hooks. Adding a folder from the `/permissions` Workspace tab produces no such event either. The same is true of adding an existing working directory again, or a subfolder of one. All three are exclusions of the `DirectoryAdded` event, which otherwise follows `/add-dir` or a `register_repo_root` request.